**Adding a second model sounds like it can only add cost. Has a setup where one Claude model hands work to another ever come out cheaper?**

Yes, on routine work with a long cost tail, where some runs get far more expensive than typical ones. The pattern is an orchestrator, a model that delegates work to a worker model. Anthropic measured it on 10 problems from BrowseComp, a browsing-agent benchmark, that Claude Fable 5 reliably solved alone. A Claude Fable 5 orchestrator with one Claude Sonnet 5 worker averaged $6.45 USD per run, against $11.99 USD for Claude Fable 5 alone, or about half. The delegated figures carry a measurement band of about 20%. The averages come from 50 delegated runs and 70 solo runs.